**Project endpoints (Compliance API)**

List projects, Get project details and Delete project are endpoints in the Apps group of Anthropic's Compliance API:

```
GET    /v1/compliance/apps/projects
GET    /v1/compliance/apps/projects/{project_id}
DELETE /v1/compliance/apps/projects/{project_id}
```

List projects returns project metadata with filtering, sorted chronologically (time ascending) by `created_at`. Get project details returns detailed information for a specific project. Delete project uses the same path with the `DELETE` method and deletes the project for compliance purposes.